An owner who reads Claude API outputs by hand and finds them fine has enough to approve prompt caching, batch processing and other free wins, which cut cost with quality untouched. That same reading is not enough to approve switching models or lowering effort. Such tradeoff changes alter what the model can do and require an eval. This is the limit that `/claude-api cost-optimize` places on manual review as a quality bar.